**`prompt.attachment` hooks on resume**

`prompt.attachment` is a hook through which a Claude Code mod can rewrite an attachment or leave it out. Version 2.1.333 changed what happens when a session is resumed: the hook's earlier rewrite or leave-out is reused, and the hook is not asked again. There are two exceptions. The earlier result is not simply reused if a new mod hooks it, or if this call is made:

```js
$.ui.invalidate('prompt.attachment')
```